**`incomplete_content` and stream events: two places to read partial output**

`incomplete_content` is one of two places that hold the partial output of an unfinished block in Resumable Messages (Claude API beta, header `resumption-2026-10-08`). The other is the block's stream events. When the last response of a turn stops inside a block, `content` omits that block and can be empty. An item of partial text has this shape:

```json
"incomplete_content": [{ "type": "incomplete_text", "text": "An ind", "citations": null }]
```

The application may show this output to the user, except when the stop is a `refusal`.